**Will imported scheduled tasks start firing on their own? And can I stop plugins or skills from coming in at all?**

They won't start by themselves. When a user imports a confirmed export file into Claude Desktop on third-party (3P), uploaded plugins, saved skills, and scheduled tasks all remain off until the user turns them on.

To keep a kind of data out of the import entirely, set its key to `false`:

- `userPluginUploadsEnabled` for uploaded plugins
- `skillCreationEnabled` for saved skills
- `scheduledTasksEnabled` for scheduled tasks

For example, setting only `skillCreationEnabled` to `false` excludes saved skills from the import.